**Decision guide: which UI Theme Designer skill fits the question?**

A coding agent that has the UI Theme Designer plugin gets two bundled skills. This guide sorts questions between them, following the plugin's description in the Claude plugin marketplace (claude.com/marketplace/plugins/ui-theme-designer).

**Is the plugin relevant to the work?**
Check the subject first. The plugin is a general one, meant for coding agents whose work involves the UI theme designer SAP Help pages or the SAP Design System. SAP Fiori design tokens count as part of that design-system coverage.

**Does the question ask how to do something in UI theme designer on BTP?**
That belongs to the first skill, which provides how-to answers.

**Does it ask about a concept in UI theme designer on BTP?**
The same first skill applies, because it gives conceptual answers as well as how-to ones.

**Is it about the SAP Design System or SAP Fiori design tokens?**
The second skill takes these questions. Theme parameters fall within its coverage.

**Is it about how parameters are used at the component level?**
This also goes to the second skill. The marketplace description names UI5, UI5 Web Components, and Fundamental Styles as the places where component-level parameter usage is covered.

| Topic of the question | Skill that covers it |
|---|---|
| Steps or concepts for UI theme designer on BTP | UI theme designer skill |
| SAP Design System and SAP Fiori design tokens | Design-system skill |
| Theme parameters | Design-system skill |
| Component-level parameter usage in UI5, UI5 Web Components, or Fundamental Styles | Design-system skill |

The skill labels in the table are descriptive shorthand for this guide rather than official names.